**The `/claude-api` skill in Claude Code 2.1.353**

The `/claude-api` skill gained new material in Claude Code 2.1.353, released December 18, 2026. It added guides for Managed Agents in C#, and guides for batches and files in Ruby and Rust. Its code was also brought in line with the current Anthropic SDKs and made use of their built-in helpers.